The website and the new backend of a genealogy service request the same permissions at Claude login, yet they fail in different ways. Visitors coming from the website get stuck on an error page. The backend logs an `invalid_scope` response.

One mistake explains both in signing in with Claude, a Beta Service whose behavior can change: a requested scope isn't allowed for the app. How that shows up depends on the request.

The website sends a standard authorization request, which produces an error page with no redirect back to the app. The backend sends a pushed authorization request (PAR) to `https://auth.claude.com/v1/oauth/par`, and that endpoint returns `invalid_scope`. The token endpoint returns the same error for a scope that isn't allowed.

The fix is identical for both paths. Turn the scope on from the app's **Permissions** tab, or stop requesting it.